A marketing manager at a consumer brand has no time to design an AI agent from scratch. He wants something his team can start using now, and he would like it to improve as colleagues correct it.

Asana offers prebuilt agents called AI Teammates, which its Claude Marketplace listing says are powered by Claude. The listing counts 30+ of these ready-to-go AI Teammates and names three areas they serve: marketing, ops, and IT. A marketing team like his is therefore one of the named audiences, and it can start from the prebuilt set.

On improvement over time, the listing says the AI Teammates learn from a team's feedback, so every workflow starts smarter than the last. That claim is Asana's own description of the product.